**Two cloud projects, same code, different certainty about errors**

Consider two Google Cloud Vertex AI projects running Claude Sonnet 5.5 with `prefix_mismatch_behavior` unset, both editing earlier turns so that replayed `thinking` blocks stop matching. The one that first used Claude there on or after August 31, 2026 gets a 400. The older one may or may not. Amazon Bedrock accounts follow the same date rule, and so do Claude Fable 5.1, Claude Opus 5.5 and Claude Haiku 5.5. The error in question comes from the preserved-thinking check.